A Claude Managed Agents stream delivers no previews of in-progress events unless that particular connection asks for them, because previews (beta) are opt-in per connection. Only `agent.message` and `agent.thinking` can be requested. Asking for a different event type, or sending over 100 values, fails with status 400. Each wanted type is named in its own copy of the `event_deltas[]` query parameter on the stream being read, as in this request for message previews only:

```text
GET /v1/sessions/{session_id}/events/stream?event_deltas[]=agent.message
```